**I need to explain to my lead what we'd get to delete by adopting Claude Managed Agents. Is there a short list?**

Four responsibilities leave your code when you migrate a Messages API loop to Claude Managed Agents, which is in beta:

1. **History.** The session stores the conversation server-side, so you stop maintaining and resending the array.
2. **Built-in tool calls.** These run automatically in the sandbox. Custom tools are the exception, and your client handles them through `agent.custom_tool_use` events.
3. **The sandbox.** You stop provisioning one for agent-generated code, because the session's sandbox covers code execution, file operations and bash.
4. **The stopping decision.** The session emits `session.status_idle` once the agent has nothing more to do.